Claude Code operational telemetry comes in two kinds, usage metrics and error reports. Each can be turned off individually with an environment variable:

```bash
export DISABLE_TELEMETRY=1        # usage metrics
export DISABLE_ERROR_REPORTING=1  # error reports
```

Setting `CLAUDE_CODE_DISABLE_NONESSENTIAL_TRAFFIC` disables all non-essential traffic at once. Both `DISABLE_TELEMETRY` and `CLAUDE_CODE_DISABLE_NONESSENTIAL_TRAFFIC` also disable feature-flag evaluation, which can make Remote Control, the feature that syncs a locally running session across devices, unavailable. `DISABLE_ERROR_REPORTING` has no such effect.